With no extra configuration, Claude Desktop on 3P locates the AWS CLI's `aws` executable through PATH. An administrator who wants the app to use the executable at a specific location supplies that location, and it must be an absolute path. The setting is one of the Bedrock connection keys: "AWS CLI path" in the app, `inferenceBedrockAwsCliPath` in managed configuration, supported from 1.13576.0.